# Saving a transcript of a local Cowork task

To keep a record of an earlier Claude Cowork task that ran on your own computer, you can save its transcript from within the task in Claude Desktop. Members of an Enterprise plan should do so ahead of any admin decision to switch Cowork off for their role or organization, since such tasks become read-only at that point. The command to type in the task is:

```
/export
```